Moving the cost of a Claude API call onto a customer's Claude organization takes a header for who, a body field for the payer, and a beta opt-in. With Linked billing, in beta, put the ID of the user profile holding the customer's connection in `anthropic-user-profile-id`, taking care, because a different linked customer's ID silently bills that customer. Opt in with the `user-profiles-billing-2026-10-01` beta header. Then set the body field `billing_policy` to `{"type": "billing_policy", "bill_to": "user_profile"}`. Should the customer's charge not go through, the request is refused and your own organization isn't billed for it.